**Removing a Plugin permanently through the Claude API**

A pipeline that finds a Plugin it did not create should not remove it for that reason alone, Anthropic cautions, because an administrator or a member might have added it in claude.ai. Removal through the Claude API is permanent and takes all of the Plugin's versions with it, matching an administrator's deletion in claude.ai. It reaches organization-owned Plugins and member-owned ones, even those of members who have left the organization. The operation is Delete Plugin:

```
DELETE /v1/organizations/plugins/{plugin_id}
```